**What breaks if I roll back `projectCoordinatorEnabled` after a pilot in Claude Desktop on third-party (3P)? I'd like everything in those projects to stop.**

Turning the key off won't stop everything. `projectCoordinatorEnabled` gives each project a project chat, where Claude starts a thread for each piece of work. When you turn it off again, users keep their projects and tasks. The project chat becomes read-only and shows **Project chats are turned off**.

Two things continue. A thread that is at work goes on, and the project's scheduled tasks keep running. To stop those scheduled tasks, set `scheduledTasksEnabled` to `false`. That key isn't limited to one project: it stops all scheduled tasks.